When does handing subtasks from a frontier Claude model to cheaper worker models pay off? Anthropic's tests turned up only two winning cases. Delegation led when the job exceeded a single context window, which an internal defect-search benchmark showed. It also led on routine tasks with a long cost tail, a result that comes from earlier models on an easy BrowseComp slice. This delegating arrangement is called the orchestrator strategy on the Claude Platform.